**Choosing effort after reading the user's question**

An application may inspect an incoming question first and only then decide how much effort Claude should spend on it. The chosen level can apply to that very question. Append the user's turn to `messages`, then place a `system` message with empty `content` and the level in `output_config.effort` immediately behind it. Because the `user` turn has new input and the `system` message comes straight after, the reply to that turn is produced at the new level. This is how per-message effort, a Claude API beta on select models, treats that position.